**Q: Our stdio client only speaks modern MCP versions and will never run `initialize`. Is `server/discover` pointless for us?**

It's optional for you, but MCP specification 2026-07-28 still marks it RECOMMENDED. A client limited to modern versions, which use per-request metadata, does not need to probe. The benefit appears when that client meets a legacy server. Some legacy servers don't check that a request comes after `initialize`, so they would process a method such as `tools/call`, which is ambiguous between the two eras, under legacy semantics. Sending `server/discover` first gives you a deterministic failure against such a server instead.